Law students at a legal-aid clinic switch between the housing and employment teams midway through term. The clinic's case-assignment app knows who belongs where, and its developer wants the Claude Enterprise (claude.ai) teams to mirror it without rebuilding either team.

In the Admin API those teams are groups, and each group's membership is a sub-resource with three operations:

```
GET    /v1/organizations/rbac_groups/{rbac_group_id}/members
POST   /v1/organizations/rbac_groups/{rbac_group_id}/members
DELETE /v1/organizations/rbac_groups/{rbac_group_id}/members/{user_id}
```

A sync run starts with `GET` to read who is in the group now. For anyone missing, `POST` adds a member. For anyone who has moved on, `DELETE` with the `user_id` appended takes them out. A switch is one `DELETE` on the old group and one `POST` on the new one. On the Enterprise Admin API key, group reads need `read:rbac_groups` and group writes need `write:rbac_groups`. Claude Console organizations lack group endpoints.